chart_15 Market Size Evolution, a required chart in Task 4 (Chart Generation) of the initiating-coverage skill in `anthropics/financial-services`, gets its data from the Market Opportunity (TAM) part of the Task 1 company research, where TAM stands for total addressable market. The next three charts share a different input: chart_16 Competitive Positioning, chart_17 Market Share and chart_18 Competitive Benchmarking are all drawn from the research's Competitive Landscape part.